**Q: I'm new to MCP and building a desktop app that acts as a host. Can the Authorization Interest Group tell me how my users should log in to my app?**

That question falls outside the group's charter. The Authorization Interest Group of the Model Context Protocol (MCP) lists authentication of end users to MCP clients as out of scope. How a host application authenticates its own users is a host concern, not a protocol concern, so your app's login is yours to design. The group does cover neighbouring subjects you may meet later, such as client identity and registration, or experience integrating the MCP authorization spec with real authorization servers.